**Worked example: retiring an old API key with the Claude Admin API**

A team wants to find a leftover key in one workspace, switch it off and relabel it. The Claude Admin API, which manages an organization's API keys among other resources, handles both parts from Python.

First the team lists the keys that are active in the workspace, filtering on `status` and `workspace_id`. Every key returned has an `id`, a `name` and a `status`, and it also includes `expires_at`:

```python
import anthropic

client = anthropic.Anthropic()

api_keys = client.organization.api_keys.list(
    limit=10, status="active", workspace_id="wrkspc_01JwQvzr7rXLA5AGx3HKfFUJ"
)
for api_key in api_keys:
    print(api_key.id, api_key.name, api_key.status, api_key.expires_at)
```

The leftover key shows up with a `null` value for `expires_at`, meaning that it was made without an expiration. Since no expiry will end it, the team deactivates it. One `update` call can both rename a key and change its status:

```python
api_key = client.organization.api_keys.update(
    "apikey_01Rj2N8SVvo6BePZj99NhmiT", status="inactive", name="New Key Name"
)
print(api_key.id, api_key.name, api_key.status)
```

A teammate then mentions a second key that the list never showed. That key is scoped to the organization instead of a single workspace, and such keys are left out whenever a `workspace_id` filter is present. Trying the default workspace's ID wouldn't help, because it matches only keys scoped to that workspace. The team drops `workspace_id` from the call, which widens the result to all Developer API keys their credential can list, organization-scoped ones included.